**`401` versus `403` on Linked billing user profile calls**

`401` and `403` mean the same things on the status check (`GET /v1/user_profiles/{id}`) as on the unlink endpoint (`POST /v1/user_profiles/{id}/unlink`) in Linked billing, part of the Claude Platform OAuth beta. With `401`, the credential is absent or invalid, or its federation rule doesn't grant the `workspace:developer` scope. With `403`, the caller isn't the operator service account of the app named in `oauth_app_id`, or it presents a token of that account that is limited to one session.